**The `--advisor` flag in Claude Code**

`--advisor` is a launch flag that chooses the advisor, the second and typically stronger model that Claude consults at key moments in a task, for one Claude Code session:

```bash
claude --advisor opus
```

For that session, Claude Code follows the flag instead of the `advisorModel` setting, and the saved setting stays as it was. Running `claude --help` doesn't list the flag. The advisor tool is deprecated and requires the Anthropic API, Claude Platform on AWS, or Claude Models on Google Cloud (Anthropic managed).